A width of 1400px is the on-screen limit for dashboards styled by Anthropic's `/build-dashboard` skill, found in the Data Analyst plugin. The limit is `max-width: 1400px` on `.dashboard-container`, and `margin: 0 auto` centers that element. Type is set in system fonts, listed as `-apple-system, BlinkMacSystemFont, 'Segoe UI', Roboto, sans-serif`. Across the top runs a dark bar whose contents spread apart and wrap when space is short; that bar is `.dashboard-header`.

```css
.dashboard-header {
    background: var(--bg-header);
    color: var(--text-on-dark);
    display: flex;
    justify-content: space-between;
    align-items: center;
    flex-wrap: wrap;
    gap: 12px;
}
```